`/mnt/memory`, like `/workspace`, sits on the single filesystem that all sessions share under Anthropic's sample webhook handler for self-hosted Claude Managed Agents workers (beta). The handler runs every claimed work item in one process, and items from separate webhook deliveries run at the same time. Sessions that attach the same memory store need attention to isolation in this setup. The other placement option, one sandbox per session, gives each session a fresh filesystem.